**Scopes for create, get, update and delete on a Zoom webinar?**

The Zoom plugin's granular OAuth scopes reference, in Anthropic's knowledge-work-plugins repository, gives one scope per operation, all on the `webinar` resource. Create a webinar uses `webinar:write:webinar`. Get a webinar uses `webinar:read:webinar`. Update a webinar uses `webinar:update:webinar`, and Delete a webinar uses `webinar:delete:webinar`. Note that creation goes under the `write` action, while changing an existing webinar goes under `update`. Each of the four is also listed with an `:admin` and a `:master` variant, so deletion, for example, appears as `webinar:delete:webinar`, `webinar:delete:webinar:admin` and `webinar:delete:webinar:master`.